Mira kicks off a review of a newly cloned repository with `claude ultrareview` and walks off for lunch. On returning she finds no findings, only `No answer in time.` followed by `Error: Workspace not trusted`.

In an untrusted folder, Claude Code's `claude ultrareview` first asks `Trust <folder>? [y/N]`. That question went unanswered for 5 minutes, so the run gave up. Declining ends similarly: answering `n` or pressing Enter produces `Ultrareview did not start: <folder> is not trusted`. In both cases no review started and the exit code is 1.

To get her review, Mira runs the command again, stays at the keyboard, and answers `y`:

```bash
claude ultrareview
```